To reach the second batch of results, Hannah tried sending the number 2. She is a platform engineer at a retailer, pulling the list of team groups that have their own Claude Code configuration, and her organization has more groups than one response holds.

Paging on `GET /v1/organizations/claude_code/managed_settings/rbac_groups` works with tokens rather than page numbers. Each response has a `next_page` field, a string or null. Hannah passes that string as the optional `page` query parameter of her next request:

```bash
curl "https://api.anthropic.com/v1/organizations/claude_code/managed_settings/rbac_groups?page=$NEXT_PAGE" \
    -H 'anthropic-version: 2026-10-21' \
    -H 'anthropic-beta: ce-claude-code-managed-settings-2026-10-06' \
    -H "Authorization: Bearer $ANTHROPIC_API_KEY"
```

If the precedence order of the RBAC (role-based access control) Groups changes between pages, she gets `409` and must start again from the first page. The endpoint belongs to the Claude Code Managed Settings API, a beta available only to Claude Enterprise organizations.